**Stream-first pattern (Claude Managed Agents, Python SDK)**

Stream-first is an ordering of two calls in the SDK's `beta` namespace. The client opens the session's event stream, sends the `user.message` from inside the `with` block while that stream is live, and only then iterates the events. The order matters because a stream delivers only events that occur after it opens.

```python
with client.beta.sessions.events.stream(session_id=session.id) as stream:
    client.beta.sessions.events.send(
        session_id=session.id,
        events=[{"type": "user.message", "content": [{"type": "text", "text": "..."}]}],
    )
    for event in stream:
        ...  # process events
```